**Newbie question, sorry! I gave my Claude Managed Agents session a $25 allowance and it looks like it used it all. What state is it in, and can I top it up?**

Its work is paused at `budget_reached`, which is where a session stops when it hits its spend cap. You can raise the cap by posting a new `max_list_cost` to the session's URL, and once that update is accepted the paused work resumes. The new cap has to exceed the list cost the session has already consumed. Amounts are in cents, so this call moves the cap to $40.00:

```bash
curl -X POST https://api.anthropic.com/v1/sessions/$SESSION_ID \
  -H "Content-Type: application/json" \
  -H "x-api-key: $ANTHROPIC_API_KEY" \
  -H "anthropic-version: 2026-10-21" \
  -H "anthropic-beta: managed-agents-2026-04-01" \
  -d '{ "budget": { "type": "limit", "max_list_cost": { "amount": "4000", "currency": "USD" } } }'
```

The number is the new cap itself, so "4000" means a $40.00 limit.